**Can this load test be spread over several processes?**

Splitting an MCP Inspector load run across generator processes is possible only under certain conditions. The server must speak HTTP or SSE, as each process needs its own session, and there must be at least as much `--load-concurrency` and `--load-requests` as there are processes. The command must also be free of `--output`, `--load-subscribe`, `--load-churn`, `--load-connections`, `--load-interval` and stepped load. Finally, it has to run from the CLI: mcpdo executes load in its daemon on an existing connection, so it offers no `--load-workers`.